A prompt caching read on Claude Platform is priced as a share of the model's base input price, and the share depends on the model. It is 2.5% on Claude Fable 5.2, Claude Mythos 5.2, Claude Fable 5.1, and Claude Mythos 5.1. It is 5% on Claude Opus 5.6, Claude Opus 5.5, Claude Sonnet 5.6, and Claude Sonnet 5.5. Other models charge 10% of base input price.